# Onboarding an engineer to Claude Platform on AWS

Your company already has a Claude Platform on AWS organization, and a new engineer needs access. Because AWS supplies authentication and access control for this Anthropic-operated platform, most of the work happens on the AWS side.

1. **Grant access in IAM.** Organization membership is managed in AWS IAM, not in the Claude Console. Claude Console sign-in is federated through IAM, so the engineer must be able to assume a role that holds this permission:

   ```
   aws-external-anthropic:AssumeConsole
   ```

2. **Have the engineer sign in from AWS.** With the role assumed, they open the **Claude Platform on AWS** service page in the AWS Console, pick **Admin** or **Developer**, and click **Sign in**. The AWS Console issues a JWT and sends the browser to `platform.claude.com`. Their Claude Console user is provisioned just-in-time during this first sign-in.

3. **Confirm the organization.** A session that starts in the AWS Console is scoped to the Claude Platform on AWS organization. The engineer should see **Account managed by AWS** at the bottom-left of the sidebar.

4. **Share the workspace ID.** It appears under **Workspaces** on the AWS Console service page and also in the Claude Console. Look for the prefix `wrkspc_` followed by an alphanumeric identifier.

5. **Choose credentials for code.** Requests authenticate either with AWS credentials or with an API key. Keys for this platform are generated in the AWS Console, so being signed in to the Claude Console is not the route to one.

6. **Point to the right SDK client.** The Anthropic SDK has a separate client class for the platform, currently in beta. In the TypeScript SDK it is `AnthropicAws`.